An `aws_sigv4` or `oauth2_authorization_code` credential in a Claude Tag Bundle is read-only to the Claude Tag API, a beta available only to Claude Enterprise organizations. The reason is its type: the API can add just `bearer`, `basic`, `gcp_service_account_key` and `oauth2_jwt_bearer`. The API can still read credentials of the other types, but people change and delete them in claude.ai.